Where a tool runs decides where a Swift app declares it. Tools that Apple's Foundation Models framework invokes on the device are client-side and belong in the framework's `tools:` array. Searching the web, fetching from the web and executing code happen on Anthropic's infrastructure, inside one round-trip. The Claude for Foundation Models package (beta, targeting the OS 27 betas) turns those on for each model through the `serverTools:` argument of `ClaudeLanguageModel`. This example, in which `auth` holds the credential, enables code execution alone:

```swift
let model = ClaudeLanguageModel(
  name: .sonnet5,
  auth: auth,
  serverTools: [.codeExecution]
)
```